**Choosing among `view`, `str_replace`, `insert` and `create`**

`view`, `str_replace`, `insert` and `create` are the commands of the text editor tool that Anthropic defines for the Claude Messages API (`"name": "str_replace_based_edit_tool"`, `"type": "text_editor_20250728"`). Each one matches a kind of task. `view` reads a file or lists the contents of a directory. `str_replace` swaps one specific string in a file for another, which suits precise edits. `insert` adds text at a specific location in a file. `create` writes a new file with the content Claude supplies. The tool is client-side, so the application runs every command in its own environment.